**Q: Stream closed means turn finished, right? That's how my C# Managed Agents wrapper marks a job complete.**

That assumption will mark unfinished jobs as done. A Claude Managed Agents event stream can close or throw while the turn is still in progress, and in the C# SDK a stalled stream throws `TaskCanceledException`. Decide completion from events: a terminated event, or an idle event whose stop reason isn't `requires_action`. Track that in a flag and check it after the loop:

```csharp
if (!done) throw new IOException("The stream ended before the turn did; reconnect.");
```

Recovery means reconnecting: open a new stream on the same session and catch up from its status and history. Don't send the user's message a second time.